`accepted_at`, `expires_at` and `invited_at` are the three timestamp fields in the example response of the Claude API's Get Invite endpoint, which retrieves an organization invite by its ID. Each value is a JSON string containing a date and a time. This excerpt shows the example values:

```json
{
  "accepted_at": "2019-12-27T18:11:19.117Z",
  "expires_at": "2024-11-20T23:58:27.427722Z",
  "invited_at": "2024-10-30T23:58:27.427722Z"
}
```